**Reference card: the Python calls for managing Claude Files API uploads**

The Claude Files API stores uploaded files in a workspace and identifies each by a `file_id`. The Python SDK has three calls for looking after what is stored.

| Task | Call |
| --- | --- |
| See your uploads | `client.files.list()` |
| Get information about one file | `client.files.retrieve_metadata(file_id)` |
| Remove one file from the workspace | `client.files.delete(file_id)` |

```python
client = anthropic.Anthropic()

files = client.files.list()
print(files)

file = client.files.retrieve_metadata(file_id)
print(file)

client.files.delete(file_id)
```

**Listing.** Files come back ordered from most recent to oldest. The `list()` call hands you only the first page, and the SDK's auto-pagination helpers reach the rest.

**Pagination vocabulary.**

- `limit` is a request parameter that sets the ceiling on files per response. It is 20 when omitted and cannot exceed 1,000.
- `next_page` is a response field holding the cursor, a marker for where the following page begins.
- `page` is the request parameter that accepts that cursor. Copy the `next_page` value into `page` to move forward one page.

A workspace with 65 files listed at the default size therefore needs four requests: three pages of 20 and a last page of 5.

**Inspecting.** `retrieve_metadata` takes a single ID and describes that file alone, with no paging involved.

**Deleting.** A deleted file cannot be recovered. It becomes inaccessible through the API shortly after the delete call, although it may persist in Messages API calls that are still active and in their associated tool uses.